**Q: I'm new to Claude Managed Agents. I made a vault for one of my users and put their GitHub token in it. How do I retire the token, and is that the same call as retiring the vault?**

They are two different calls. A vault holds credentials for one end user, and vaults and credentials each have their own archive endpoint. In the Anthropic Python SDK:

```python
# Archive one credential
client.beta.vaults.credentials.archive(credential.id, vault_id=vault.id)

# Archive the vault
client.beta.vaults.archive(vault.id)
```

The credential call takes the credential ID first and the ID of its vault as `vault_id`. The vault call needs only the vault ID. Archiving keeps the record for audit and retrieval. Be aware that archiving the vault does not automatically archive its credentials.